Overnight, a game studio's agent runs builds in its sandbox, reads the failures, patches code and tries again. Nobody watches it. The team never capped spending, relying on a stuck turn to halt by itself after several hundred replies.

That safety net is absent in self-hosted Claude Managed Agents 0.20.0. A turn that calls sandbox tools or custom tools doesn't stop at 500 model replies, so it can run without a limit and keep spending.

The control to use is a session budget, and every unattended session should get one. The budget's amount is written in cents: `"500"` means $5, so a $20 cap for the nightly build job is `"2000"`. A studio upgrading from 0.18.0 should look for every scheduled or background job that creates sessions and assign each session a budget.